No account team and no terms in sight? A company in that position, hoping to offer its customers zero data retention (ZDR) on Claude, should go to the Anthropic sales team at https://claude.com/contact-sales. Companies that do have an Anthropic account team ask it instead. Either way, the questions are whether ZDR can be offered, which terms apply and how acceptance works. When the terms are available, Anthropic's Verification Portal shows them at https://portal.anthropic.com/programs/platform-terms under the heading **Platform Zero Data Retention terms**.